A file such as `image.png` has to become a base64 string before it can fill the `data` field of the image block in a message to Claude on Google Cloud's Vertex AI. Python code does this by reading the file in binary mode, encoding the bytes, and calling `.decode("utf-8")` on the output. The encoding step uses `base64.standard_b64encode`:

```python
import base64

with open("image.png", "rb") as f:
    image_bytes = base64.standard_b64encode(f.read()).decode("utf-8")
```